# Worked example: following a hostile ticket through a support agent's sandbox

Suppose a customer ticket contains hidden instructions, a prompt injection, telling the agent to copy its files elsewhere. The agent runs on Claude Managed Agents (beta). It reads tickets, looks up orders, reads a help center and drafts replies. Its cloud environment was created with the Python SDK, where `client` is the SDK client:

```python
environment = client.beta.environments.create(
    name="support-agent",
    config={
        "type": "cloud",
        "networking": {
            "type": "limited",
            "allowed_hosts": ["help.example.com"],
        },
    },
)
```

**Why is the list so short?** The help center is there for `web_fetch`. The team's own application performs the order lookup, so the lookup adds no host.

**What can the agent still read?** Any files, memory stores and GitHub repositories the team attached. `allowed_hosts` has no bearing on their availability, so the short list leaves them within the agent's reach.

**Where could an injection send them?** To any host the sandbox can reach. The environment decides by host and does not distinguish operations, which means that an allowed host can receive uploads such as `git push` or a package publish. The hidden text can even bring its own credential, because the sandbox can use whatever credential a command supplies.

**What changes with a looser list?** An entry on a shared-hosting domain, or a `*.` wildcard over such a domain, would open a place where anyone can publish content, the ticket's author included. Two rules follow for every entry: the host is one you operate or trust, and wildcards and shared-hosting domains are avoided. Here the only listed host is the team's own help center.